**Do built-in, MCP, and custom tool calls each report their permission result differently? I'd like one code path.**

One path mostly works. Claude Managed Agents (beta) puts the same field, `evaluated_permission`, on all three tool-use event types: `agent.tool_use`, `agent.mcp_tool_use`, and `agent.custom_tool_use`. Its value is `"allow"`, `"ask"`, or `"deny"`, and it is recorded whichever permission policy governs the tool, whether `auto`, `always_ask`, or `always_allow`.

Amazon Bedrock is the case to handle separately. There, an `agent.custom_tool_use` event includes `evaluated_permission` only when at least one of the agent's custom tools sets a `permission_policy`, so your code should expect the field to be missing otherwise. SDK spellings vary too: `evaluatedPermission` in Java and PHP, `EvaluatedPermission` in C# and Go.